**Q: How can I see which TLS certificates our LLM gateway actually sends? I suspect that's why Claude Desktop on 3P sessions fail verification.**

Run `openssl` in a terminal on a machine that connects to the gateway directly, replacing `llm-gateway.example.corp` with your gateway's host name in both places:

```bash
openssl s_client -connect llm-gateway.example.corp:443 -servername llm-gateway.example.corp -showcerts </dev/null
```

Look in the output for the intermediate certificate that issued the gateway's certificate. If it isn't there, configure the gateway, or the load balancer in front of it, to send its full certificate chain. A missing intermediate is one cause of `SSL certificate verification failed (UNABLE_TO_VERIFY_LEAF_SIGNATURE)` in the Claude tab of Claude Desktop on third-party (3P); a private certificate authority that the device doesn't trust is the other.